**Can I revoke a share on someone's personal plugin?**

*I'm an admin on Claude Enterprise. A member shared their own plugin, and I can see that through the Plugins API. Can I edit it there? And does a listed share always mean real access?*

No on both counts. Shares control who can use a member-owned plugin, and its owner manages them in claude.ai, sharing with every member, a group, or named members. The API is read-only for them: `GET /v1/organizations/plugins/{plugin_id}/shares` lists shares and nothing changes them.

A listed share can also be inactive. If your organization has switched off a kind of sharing in its claude.ai settings, shares of that kind stay in the list but grant nobody access while the setting is off. The list gives no sign of that setting's state.